**Q: I figured the Claude SDK tries the short-lived token methods first and only uses the environment variable as a last resort. Is that the order?**

It's the reverse. When the `ANTHROPIC_API_KEY` environment variable is set, both the Claude SDK and the `ant` CLI use it, and they don't look for a CLI sign-in (the token stored by `ant auth login`) or for Workload Identity Federation (short-lived tokens for workloads that have an identity provider).

In practice, a leftover variable on a laptop, server, or CI job keeps that code on the key no matter which of those two methods you've set up. A credential that your code passes to the SDK ranks even higher than the variable. To see which credential the CLI is using, run:

```bash
ant auth status
```